**Decision guide: when internal sources come up short**

The customer-research skill, part of Anthropic's customer-support plugin, ranks its sources in five tiers and gives Claude instructions for cases where evidence is thin.

**If material from outside the company is needed,** Tier 4 covers it. These external sources include web search across official documentation, blog posts and community forums, plus public knowledge bases, help centers and release notes. Third-party documentation from integration partners and complementary tools belongs here too.

**If direct sources don't yield an answer,** Tier 5 applies. It is inferred or analogical evidence of three kinds: similar situations (how similar questions were handled before), analogous customers (what worked for comparable accounts) and general best practices (industry standards and norms).

**If no connected source returns results,** Claude is to perform web research on the topic and ask the user for internal context. Two of the skill's sample prompts are:

- "I couldn't find this in connected sources. Do you have internal docs or knowledge base articles about this?"
- "Is there a subject matter expert who would know the answer?"

A third asks whether the team has discussed the topic before and which chat channels Claude should check.

**In that same situation, if the answer has limits,** Claude is told to state them openly. For web-only evidence the suggested wording is "This answer is based on web research only — please verify against your internal documentation before sharing with the customer." For an unconfirmed lead it is "I found a possible answer but couldn't confirm it from an authoritative internal source."